**`mcpdo tools/call --load`: flags, output and exit code**

`mcpdo tools/call --load` runs an MCP Inspector load test on an open daemon connection and accepts all of the CLI's load flags apart from `--output` and `--load-workers`. Under the default `--format text`, it prints the same summary table as the CLI and writes progress lines to stderr. `--format json` emits the summary object directly, without a `{ "result": … }` envelope and without progress lines. When a threshold or baseline is breached, the summary prints first and the command then exits `10`, using the CLI's envelope `code`.